More than a hundred million tokens of relevant information can pile up around one mergers and acquisitions deal: market data, financial documents, past transactions and buyer profiles. For an investment bank applying AI to such deals, that volume made context the main bottleneck rather than model intelligence, in the account of its CEO, Ori Eldarov. The bank was OffDeal, and Anthropic's case study calls context its deepest constraint in the period before it adopted the Claude Agent SDK.